# Choosing an OAuth scope for a Workload Identity Federation rule

A Workload Identity Federation rule on Claude Platform carries an `oauth_scope`. That value decides which Claude API endpoints are open to the access token minted under the rule, and a call to any endpoint beyond it returns HTTP 403. Five scopes exist, so start from what the workload does.

**It only calls Claude.** Choose `workspace:inference`. The token reaches Messages (streaming and token counting included), Models, and the OpenAI-compatible chat endpoint in the rule's workspace. This suits workloads that never manage Files, Skills or other resources.

**It replaces a workspace API key.** Choose `workspace:developer`, which gives the same access that a workspace API key has in that workspace. It covers every non-administrative endpoint there: Messages with streaming and token counting, Models, Managed Agents and their sessions, Files, and Skills.

**It operates MCP tunnels.** Choose `workspace:manage_tunnels`. Through the MCP tunnels API the token can create, list, get and archive tunnels, register and archive CA certificates, and reveal and rotate the tunnel token. A rule created from the Claude Console's create-tunnel modal has this scope locked.

**It administers the organization.** Choose `org:admin` for full Admin API access, apart from a few requests, covering areas such as organization members, invites, workspaces and API keys. Such a token can create or modify only rules scoped to `workspace:developer` or `workspace:inference`, and it cannot update an issuer that backs a rule with another scope.

**It reads flagged messages.** Choose `flagged_messages:read`, which opens the Safety Cases API endpoint that reads a flagged message from any workspace in the organization.